`cache_creation_input_tokens` reports tokens being written to the prompt cache on the Claude API, and these count toward the default input tokens per minute (ITPM) limit. So does `input_tokens`, the tokens after the last cache breakpoint. The third field, `cache_read_input_tokens`, reports tokens read from the cache and is left out. The amount that counts toward ITPM is:

```text
input_tokens + cache_creation_input_tokens
```